New sandboxes start fine at a bookkeeping app, so its developer suspects that the remaining migration commands are optional cleanup. The app runs self-hosted Claude Managed Agents on Google Kubernetes Engine (GKE) and is moving from the Agent Sandbox `v1alpha1` API to `v1beta1`.

Step 5 is required: without it, later GKE versions refuse new sandboxes. It records `v1beta1` as the only stored version on four custom resource definitions (CRDs), once for the cluster:

```bash
kubectl patch crd sandboxes.agents.x-k8s.io --subresource=status \
  --type=merge -p '{"status":{"storedVersions":["v1beta1"]}}'
kubectl patch crd sandboxclaims.extensions.agents.x-k8s.io --subresource=status \
  --type=merge -p '{"status":{"storedVersions":["v1beta1"]}}'
kubectl patch crd sandboxtemplates.extensions.agents.x-k8s.io --subresource=status \
  --type=merge -p '{"status":{"storedVersions":["v1beta1"]}}'
kubectl patch crd sandboxwarmpools.extensions.agents.x-k8s.io --subresource=status \
  --type=merge -p '{"status":{"storedVersions":["v1beta1"]}}'
```

The developer must finish step 4, which stores every object as `v1beta1`, before running these. Kubernetes doesn't verify that, and an object missed there can't be read or deleted after `v1alpha1` is gone.